According to the PGA – Play Golf listing in the Claude marketplace, the value of coaching from a PGA of America Golf Professional lies in two things the professional brings: expertise and on-course insight. The listing says these help a golfer "understand your game more clearly and improve where it matters most." The app itself finds such a coach, matched to goals, skill level, location and schedule.